A tinkerer's hallway display shows a short rhyming weather forecast each morning. It uses no SDK, only plain web requests, and he is unsure what to call the header that holds his secret. He also intends to post the whole project online with the secret left in.

For Claude in Microsoft Foundry, either header name works with API key authentication: `api-key` or `x-api-key`. The value is the **Key** on the deployment's **Details** tab, reached in the new Foundry portal through **Build**, then **Models**. The same tab shows the **Target URI**, the endpoint URL.

The publishing plan needs to change. Anyone with access to that key can make requests to Claude through his Foundry resource, so it must never be committed to version control or shared publicly. He removes it from the project before posting.